**Q: If both upgrades and downgrades go through fine on the Claude API, why should I care which way I switch models mid-chat?**

Direction decides whether the earlier reasoning gets used. As of 2026-09-03 the request returns 200 either way, but the fate of the replayed `thinking` blocks differs.

Take Claude Opus 5 and Claude Fable 5.1. On an upgrade, Claude Fable 5.1 reads the blocks that Claude Opus 5 produced, so they are kept and fed to the model. On a downgrade, Claude Opus 5 cannot read Claude Fable 5.1's blocks, so the API leaves them out of that call and the model answers without that reasoning. The loss is limited to that request: your `messages` array is not edited, and the blocks remain in your history.